When `tax-prep`, the tax skill in Anthropic's small-business plugin, delivers its accountant packet, the format follows the business owner's stored preference. Claude checks the `Output preference` entry in the `## Business context` block, following a shared style guide rule kept in `../../shared/artifact-style.md`. The skill also states explicitly that Claude must never default to a markdown file for this deliverable.